A research nurse expects some volunteers to say yes to the study but no to having their leftover blood kept for later projects. He wonders whether such a person can still enroll.

The protocol his site will follow was drafted with Anthropic's clinical-trial-protocol skill, from the anthropics/life-sciences repository. Its guidance for Section 10.4, Future Use of Stored Specimens and Data, treats consent for future research as optional. That consent is collected apart from the main one, either in a separate section of the informed consent form (ICF) or on a separate consent form. Because the choice is voluntary, a participant may consent to the study and decline future use. Declining has no impact on study participation, so under this guidance the nurse's volunteer can enroll like anyone else.